**Worked example: cost and acceptance rate from one Claude Code usage record**

A finance analyst has called the Claude API's beta endpoint `GET /v1/organizations/usage_report/claude_code` and wants two numbers for one developer's day: what it cost and how often Claude Code's proposals were accepted. The relevant part of the record reads:

```json
{
  "model_breakdown": [
    {
      "estimated_cost": {"amount": 186, "currency": "USD"},
      "model": "claude-opus-5-5",
      "tokens": {"cache_creation": 2340, "cache_read": 8790, "input": 45230, "output": 12450}
    },
    {
      "estimated_cost": {"amount": 42, "currency": "USD"},
      "model": "claude-sonnet-5-5",
      "tokens": {"cache_creation": 890, "cache_read": 3420, "input": 23100, "output": 5680}
    }
  ],
  "tool_actions": {
    "edit_tool": {"accepted": 25, "rejected": 3},
    "write_tool": {"accepted": 8, "rejected": 0}
  }
}
```

`model_breakdown` has one entry for each model used, with the model's name, four token counts (`input`, `output`, `cache_creation`, `cache_read`) and an `estimated_cost`. The `amount` is expressed in minor currency units, and `currency` gives the currency code. For USD the unit is the cent, so `claude-opus-5-5` accounts for $1.86 and `claude-sonnet-5-5` for $0.42. The sum is 228 cents, or $2.28, and it is an estimate.

`tool_actions` is a map whose keys are tool types. Each value counts the tool action proposals that the user accepted and rejected. For `edit_tool`, 25 of 28 proposals were accepted, about 89 percent. All 8 `write_tool` proposals were accepted.

To file the result under the right account type, the analyst then reads two more fields of the record. `customer_type` is `"api"` for API customers and `"subscription"` for Pro/Team customers. The optional `subscription_type` names the tier, `"enterprise"` or `"team"`, and is `null` for API customers.